An engineering manager keeps hiring strong developers and then watching them spend a whole season before contributing any code. He wonders whether the delay is unavoidable. Tribe AI, a startup that builds AI products for large enterprises, measured the same gap. CTO Pooja Brown said in Anthropic's case study that Tribe tracked the time from joining to the first pull request (PR), a proposed code change, and it ran three to four months. Skill was not the obstacle; she called the hires extremely skilled. The time went to meetings and tapping on shoulders to learn whether a change would produce value. By her account, new engineers shipped code changes in under five days once frontier models like Claude gave Tribe the tools and access to supply them with the right context.